Getting text out of a scanned PDF is a two-step job: turn the pages into images, then recognize the characters in each image, which is called OCR. Two Python packages must be installed, pdf2image for the conversion and pytesseract for the recognition. This is the method given in the pdf skill of Anthropic's anthropics/skills repository.

```python
# Requires: pip install pytesseract pdf2image
import pytesseract
from pdf2image import convert_from_path

images = convert_from_path('scanned.pdf')
for image in images:
    print(pytesseract.image_to_string(image))
```